**Stopping users from approving Microsoft 365 connector permissions themselves**

Some Microsoft Entra tenants let users consent to an app's permissions on their own. An administrator who wants to be the only source of approval for Anthropic's remote Microsoft 365 connector, which serves Claude Desktop on 3P, can require assignment on the connector app, listed in Entra as **M365 MCP Server for Claude**. From then on, only administrator consent counts, whatever the tenant's user consent settings say. There is one ordering risk: tokens for the app go only to assigned users, so anyone not yet assigned when the requirement takes effect can't get one. Add people before enabling it.